An interactive HTML dashboard with filters and charts and a Python visualization come from different commands in Data, a plugin in the Claude plugin marketplace. A user who wants the dashboard runs `/build-dashboard`. One who wants a visualization made in Python runs `/create-viz` instead. Both are among the six slash commands that the plugin provides.